The `result` field of `span.outcome_evaluation_end` says whether an outcome in Claude Managed Agents (beta), a goal graded against a rubric, is over. `satisfied`, `max_iterations_reached`, `failed` and `interrupted` are the terminal values, and any one of them ends the outcome. The remaining value, `needs_revision`, is not terminal: the agent begins another iteration and the session keeps running. After `max_iterations_reached` there are no further grader cycles, although the agent may make one final revision before the session goes `idle`.